**Q: Surely DXC sped up its workers' comp calculation mainly to keep regulators happy?**

Bill Pieroni, DXC Technology's Global AI, Strategy & Growth Executive, gave a different reason. In Anthropic's customer story, he said the speed of the Claude-powered calculation matters because of the people waiting on it. The calculation, pre-injury average weekly earnings, determines what an injured worker receives while recovering. "These are injured people," Pieroni said. "This is making a real difference. These people need this money. They can't wait for it. It's not about compliance. It's about doing the right thing for the insured." He did also describe the number as highly regulated.